# What to hand back after loading a page for Claude

An uptime service for small online shops wants Claude to visit storefront pages and describe any that look broken. The developer's first draft loads the page and returns a sentence he formats himself.

The beta browser toolset in the Anthropic Python and TypeScript SDKs defines a structured shape for this step. Your driver, a `BetaAbstractBrowserToolset20260801` subclass, implements `navigate`. The method receives a `BetaBrowserNavigateInput` with `url` and `tab_id`, and it returns a `BetaBrowserNavigateResult` with `url`, `status` and `title`. The SDK builds the `tool_result` from that return value, so hand formatting isn't needed.

```python
def navigate(
    self, context: BetaToolsetCallContext, input: BetaBrowserNavigateInput
) -> BetaBrowserNavigateResult:
    page = self.backend.goto(input.url, input.tab_id)
    return BetaBrowserNavigateResult(
        url=page.url, status=page.status, title=page.title
    )
```

`self.backend` is his own browser automation wrapper. In TypeScript, the async method returns a plain object: `{ url: page.url, status: page.status, title: page.title }`.